Tomás runs IT for a design agency with a Claude Enterprise organization. Before building anything, he wants a quick look from his terminal at what each employee is allowed to spend and what they have spent so far.

The Claude API's List Effective Spend Limits endpoint answers this with a single GET request. It takes no request body, and none of its query parameters is required:

```bash
curl https://api.anthropic.com/v1/organizations/spend_limits/effective \
    -H 'anthropic-version: 2026-10-21' \
    -H "Authorization: Bearer $ANTHROPIC_API_KEY"
```

With no parameters, a page covers up to 20 members, the default for `limit`, and returns one row per period for which each member resolves a spend limit. Tomás can narrow the report later with the optional `period[]` and `user_ids[]` parameters. The endpoint is supported for Claude Enterprise organizations only, not for Claude Console organizations.